**Can an agent defined with the Anthropic Terraform provider spin off work to another instance of itself, or must every delegate be a different agent?**

It can. Put a `{ self = {} }` entry in the list, and the agent may delegate to copies of itself. Other agents go in as `{ agent = { id = ..., version = ... } }`. That named-agent shape works in both lists of the `multiagent_20261001` type: `subagents.enabled.predefined_agents`, the agents it can delegate to, and `workflows.enabled.predefined_agents`, the agents a workflow can use.

```hcl
multiagent = {
  multiagent_20261001 = {
    subagents = {
      enabled = {
        predefined_agents = [
          { self = {} },
          { agent = { id = anthropic_beta_agent.editor.id, version = anthropic_beta_agent.editor.version } },
        ]
      }
    }
  }
}
```

With this setting on an `anthropic_beta_agent`, the agent can hand work to the editor agent or to a copy of itself.